The Token counting API passed two milestones in late 2024. Anthropic first added token counting to the Claude API on November 1, 2024, as a way to determine the total number of tokens in a Message prior to sending it to Claude. On December 17, 2024, the Token counting API became available without a beta header, so developers could calculate token counts for their messages without opting in to a beta.